**Q: `/clear` or `/compact` in Claude Code? How do I decide?**

Use `/clear`, which wipes the chat history, when starting a new task. Use `/compact`, which condenses the conversation into a short recap, when continuing a long one. A simple test settles most cases: if your next prompt would make perfect sense in a brand-new session, run `/clear` before sending it. Suppose you just finished debugging a login redirect and now want a database migration. Every previous message is resent on every turn, so without clearing you pay for the redirect discussion on each new message. Because `/clear` cannot be undone, copy out anything you still need first.